Loading happens on its own once a skill, meaning a packaged way of doing a task, has been added to Claude. The user writes a request as usual, and Claude picks up the relevant skill without a separate step. One condition applies: the task as described has to reference what the skill is called or how it is described. In Claude Skills, the trigger is the skill's name or description.